**Start-to-finish order for app-wide tracing**

*Could someone lay out the whole sequence for a small Java program that traces its Claude API calls with OpenTelemetry globally? I keep finding fragments and can't tell what goes first or what cleanup is needed.*

Once you have a tracer provider, four steps follow: register OpenTelemetry globally with that provider and a W3C trace context propagator, create the Anthropic Java SDK client, make your calls, and close the provider.

```java
OpenTelemetrySdk.builder()
    .setTracerProvider(tracerProvider)
    .setPropagators(ContextPropagators.create(W3CTraceContextPropagator.getInstance()))
    .buildAndRegisterGlobal();

var client = AnthropicOkHttpClient.fromEnv();
// ... make calls ...
tracerProvider.close();
```

Registration comes first because the provider must be in place before the first call that should be traced. The propagator line is there because OpenTelemetry for Java registers none when built in code.